**Briefing: the Claude Agent SDK for TypeScript and its license notice**

The Claude Agent SDK is Anthropic's kit for programmatically building AI agents with Claude Code's capabilities. According to the README of the GitHub repository anthropics/claude-agent-sdk-typescript, developers can use it to create autonomous agents that understand codebases, edit files, run commands and execute complex workflows. The package is published on npm as `@anthropic-ai/claude-agent-sdk`.

*Who holds the copyright.* The repository's LICENSE.md file names Anthropic PBC as the copyright holder and reserves all rights. Its wording is short: "© Anthropic PBC. All rights reserved. Use is subject to Anthropic's Commercial Terms of Service."

*Which terms govern use.* LICENSE.md does not spell out the conditions of use itself. It points to a separate document, Anthropic's Commercial Terms of Service, which it links at https://www.anthropic.com/legal/commercial-terms. A developer who wants to know the conditions for using the TypeScript SDK reads them at that address.

*The earlier name.* The README states that the Claude Code SDK is now the Claude Agent SDK. It directs people who are migrating to a guide that details the breaking changes, at https://docs.claude.com/en/docs/claude-code/sdk/migration-guide.

*Data collection.* Anthropic says in the README that it collects feedback when the Claude Agent SDK is used. That feedback includes usage data, such as code acceptance or rejections, and associated conversation data.